A Claude conversation keeps its context across many rounds of feedback on a presentation deck. Earlier decisions remain available, so a user can write "use the same layout approach as the challenges slide" or "go back to the color we used before." Nothing has to be re-explained or rebuilt from scratch, which makes iterations faster and more consistent.